Official brand documentation at enterprises often sits in Confluence spaces, Tribe AI's Brand Voice plugin notes, and reaching it takes three kinds of search. Templates are found with queries for email, proposal and presentation templates. Pages are found with phrases like "editorial guidelines", "content standards" or "voice and tone guidelines". Whole spaces are identified by the labels "brand", "style-guide" or "guidelines", or by the names "Marketing", "Brand", "Communications" and "Sales Enablement". This three-level approach is the Atlassian Confluence strategy of the plugin's discover-brand skill.